The maintainer of an MCP server for genealogy archives has users who connect it to Claude Managed Agents. Some archive searches take hours, and he wants to know what his server must support so those searches can run in the background.

Two things are required. MCP Tasks on Claude Managed Agents, in beta as of December 9, 2026, works with MCP servers that support the MCP Tasks extension and protocol version 2026-07-28. An MCP Task is a background job that runs for up to 24 hours while the agent keeps working and replying to messages.

He therefore checks his server for both the extension and that protocol version. His users have their own step: they turn on async tools when creating a session by setting `async_tools` to `{"type": "enabled"}`. A finished search then sends its result back to the agent.